**What credential do calls to `auth.claude.com` need for Linked billing?**

I see `YOUR_CLIENT_ASSERTION_JWT` as a placeholder in Anthropic's sample code. Does Anthropic hand me that value?

**Answer:** No, it comes from your own identity provider. In Linked billing, the beta Claude API feature for billing a customer's Claude organization, requests to `auth.claude.com` need a client assertion. That is a JWT issued by your identity provider for your OAuth app's **Expected audience**.

Anthropic's Linked billing samples accept it in one of two ways. Some read it from a file, whose location you give in `CLIENT_ASSERTION_FILE`. Others contain the placeholder `YOUR_CLIENT_ASSERTION_JWT`, which you replace with the JWT itself.